A systems engineer named Dana spends the morning in Claude Code on Opus 5.6, through the Anthropic API. She left the speed toggle on, reasoning that it does nothing for this model. Partway through, one request is flagged, and she notices that her session is now on Opus 5.

Her reasoning about fast mode, the `/fast` setting that trades a higher per-token price for quicker responses, held only while she stayed on Opus 5.6, which runs at standard speed on the Anthropic API. After a flagged request, Claude Code can move a session from Opus 5.6 to a model that has fast mode, such as Opus 5, where fast mode is in research preview. With fast mode on, later turns can then be billed at fast mode pricing.

If Dana doesn't want that rate, she turns the setting off with `/fast off`.